`agent_id` is one of the common input fields for Claude Code hooks. On the `TeammateIdle` event, which fires when an agent team teammate finishes its turn and is about to go idle, `agent_id` identifies the in-process teammate concerned. This use of the field requires Claude Code v2.1.290 or later. It may also be absent from the input, so a handler has to cope with a missing value.